At an engineering consultancy, developers work with Claude Code, project staff use Cowork, and the finance team uses Claude in Excel and Outlook. A platform engineer is designing a process for keeping and looking over Claude sessions, and he asks whether the finance team's sessions can be included with the others.

They can. According to Anthropic's Claude changelog, the Compliance API's local session endpoints are generally available for Claude for Microsoft 365 sessions in Excel, PowerPoint, Word, and Outlook, "so you can build retention and review on them alongside Cowork and Claude Code." Retention means keeping the session records, and review means examining them.

The engineer builds that process himself on the local session endpoints, covering the Microsoft 365 sessions next to the Cowork and Claude Code ones. The changelog entry is listed for Enterprise accounts.